**Scheduled tasks after a Claude Desktop on third-party (3P) copy**

Scheduled tasks that are enabled on the old device run on both devices if that device stays in use after an administrator copies the user's data. The last step of the copy prevents this: retire the old device, or turn off its scheduled tasks in Claude Desktop there. Separately, any scheduled task that recently missed a run executes once on the new device, soon after the app launches.